**Laying out rows, columns, and text in a Claude Code mod**

To place items side by side in a Claude Code mod's drawing, wrap them in a `Box` with `flexDirection: 'row'` and space them with `columnGap`. To stack them, use `'column'`. Words go in the `children` of a `Text`. The nested result is the element tree that a `ui.render` hook returns. A mod is a plugin with hook code, and its JavaScript obtains `Box`, `Text`, and `Button` from `$.ui.resolve(e)`.

```javascript
const { Box, Text, Button } = $.ui.resolve(e)
const row = Box({
  flexDirection: 'row',
  columnGap: 2,
  children: [Text({ children: ['Count: ' + count] })],
})
```